How long can a shortcut stay in place? A car-wash franchise's developer has a review-reply agent on Claude Managed Agents (beta). A script in its cloud sandbox, which uses `limited` networking, drafts replies through the Messages API with a key from the franchise's second Claude organization. It works, and she wants to schedule the cleanup.

Her deadline is December 14, 2026. The Claude API rejects some calls that come from cloud sandboxes with `limited` networking, and before that date it still accepts many of them, this Messages API call included. She should find the affected calls and move them out of the sandbox before December 14, 2026. Under the restrictions, her call fails with a 403 error even though the key is valid and `api.anthropic.com` is an allowed host.